A search engineer has already built a system that finds the right internal documents, and she wonders whether pairing it with a language model would improve the final answers. SK Telecom (SKT) did this. It integrated its in-house RAG model with Claude for end-to-end retrieval-augmented generation (RAG), an approach in which retrieved material feeds the generated response. Eric Davis, Head of AI Tech Collaboration Group at SKT, called the result "a killer combination." According to Anthropic's case study, the integration boosted the performance of SKT's Telco LLM, its telecom large language model, from 3.3 to over 4.3. The case study describes this as a major achievement in the Korean market, where efficiency and customer service standards are exceptionally high.